**A `wag` credential has no field for an agent ID. So how does the MCP server tell my ticket-triage agent from my reporting agent when both use the same vault?**

The agent ID travels in the grant, not in the credential. In Claude Managed Agents, a `wag` credential (for workload authorization grants, in beta and available by request) specifies which server to call and says nothing about who is calling. Identity is added at call time: Anthropic signs a short-lived JWT, the grant, that carries the ID of the agent making the call. Your triage agent and your reporting agent therefore present different grants, and each receives its own access token. Sharing the vault does not merge their identities.